The founder of a market research service wants a stronger model to steer his cheaper one, and he has two questions before launch: can he pick any second model, and whose prices apply to its work? The advisor tool in the Claude Messages API (beta header `advisor-tool-2026-03-01`) lets the executor, the model named in the request, consult an advisor model for a plan. The `model` field of the tool definition can't be arbitrary, because it has to form a valid pair with the executor. Claude Sonnet 5 as executor with `claude-opus-5-6` as advisor is one such pair.

```json
{"type": "advisor_20260301", "name": "advisor", "model": "claude-opus-5-6"}
```

For his cost forecast, each advisor call is billed at the advisor model's rates, here those of `claude-opus-5-6`. The bulk of token generation still happens at the executor's rates.